An app that wants someone's email address from signing in with Claude, a beta feature, finds it in the ID token, so it must ask for the token too: `openid email`. The person's name works the same way with `openid profile`. On its own, `openid` returns an ID token that identifies the person. With `offline_access`, these make up the four sign-in scopes, open to either client type.